**How far does a `blocked_domains` entry reach? I want one unreliable site kept away from my agent completely.**

An entry covers the host you name plus its subdomains, and no other host. On the `web_search` and `web_fetch` tools in Claude Managed Agents (beta), blocking `example.com` leaves open every other route to the same material, including web archives, caches, mirrors, and related domains you never listed.

That makes `blocked_domains` (Java and PHP: `blockedDomains`; C# and Go: `BlockedDomains`) unsuitable as a security measure. Invert the approach by setting `allowed_domains` on each web tool and naming the hosts you trust, so that you don't have to anticipate each place where a copy might be hosted.